A developer leaves a line that writes to the console in a library module of the Anthropic Python SDK and caches a function with the standard library's decorator. The linter rejects both. In the anthropic-sdk-python repository, Ruff's `select` list, the set of rules it enforces, is short, and CLAUDE.md names two of those rules.

`T201` bans `print` outside `tests/`, `examples/`, `scripts/` and `bin/`, so the call has to come out of library code. `TID251` bans `functools.lru_cache`, and the replacement is `lru_cache` from `_utils`.

She has also added a `noqa` comment out of habit, for a rule she knows from another project. A `noqa` for a rule that isn't selected does nothing, so CLAUDE.md says not to add one. Running `./scripts/lint`, which includes ruff, checks her fixes.